The credit for unused time applies when a Claude Team plan is switched from monthly to annual billing. Because the new annual plan starts immediately after an Owner or Primary Owner clicks "Confirm subscription," part of the previous monthly plan may remain unused. Any such time left on the monthly plan is credited.